No file line numbers appear on an Edit step, and the diff covers only the two strings passed to the tool, `old_string` and `new_string`, rather than the full file. That is how edits made with Claude Code's Edit tool are shown in Replay Theater, the mod in anthropics/claude-code-playground that steps through the edits Claude made during the last turn.